In a chess-coaching site's Java back end, one thread posts the student's game to an agent while a second thread starts listening for commentary. When the posting thread wins the race, the remarks on the opening never reach the screen.

Claude Managed Agents delivers a session's live output over an SSE (server-sent events) stream, and that stream carries only events that occur after it opens. A fixed order removes the race: open the stream in try-with-resources, then send the user message inside the block.

```java
try (var stream = client.beta().sessions().events().streamStreaming(session.id())) {
    client.beta().sessions().events().send(session.id(), EventSendParams.builder()
        .addEvent(BetaManagedAgentsUserMessageEventParams.builder()
            .addTextContent("Comment on this game move by move")
            .build())
        .build());

    for (var event : stream) {
        // handle each event here
    }
}
```

Looping over `stream` directly, as shown, needs Anthropic Java SDK 3.3.0 or newer.